**I opened a file in the finance plugin from Anthropic's knowledge-work-plugins repo and it says `~~data warehouse`. Is that a typo, or am I supposed to replace it with something?**

It is deliberate. Files in the finance plugin of Anthropic's knowledge-work-plugins GitHub repository use the pattern `~~category` as a placeholder for whatever tool the user connects in that category. The two tildes mark the start of the placeholder, and the words after them name the category. So `~~data warehouse` might mean Snowflake, BigQuery, or any other warehouse that has an MCP server. The text refers to the kind of tool, and the product behind it is the one that you have connected. A user who has connected BigQuery and a user who has connected another warehouse with an MCP server read the same placeholder in the same file.